While auditing her company's setup, an IT manager named Noor heard from a colleague at another firm about an option that lets the gateway control Claude Code. She searched her Enterprise Admin Console, found nothing, and worried that it was active somewhere out of sight.

The option is the **Gateway-managed Claude Code** switch. If the console doesn't show it, the switch is off. Where the connection has an identity provider, the switch changes nothing for Claude Code in a terminal, so Noor's firm, which uses one, has no terminal behavior to review.

The switch matters when it is on with **Interactive sign-in** and no identity provider. In that setup, once a developer runs `/login` in Claude Code, the session follows the gateway's own settings, and none of the console settings apply.